**Design note: splitting setup from runtime in a C# Managed Agents service**

Our service runs coding jobs on Claude Managed Agents through the beta methods of the Anthropic C# SDK. We divide the code into a setup stage and a runtime stage.

**Setup.** This stage creates the agent and the environment, then records their IDs. An agent is a persistent resource, so there is no reason to recreate it for each job. The environment, which holds the network configuration, is a cloud one with limited networking:

```csharp
var environment = await client.Beta.Environments.Create(new()
{
    Name = "my-dev-env",
    Config = new BetaCloudConfigParams { Networking = new BetaLimitedNetworkParams() },
});
```

We leave `AllowedHosts`, `AllowPackageManagers` and `AllowMcpServers` unset for now, and will set one if a job turns out to require it.

**Runtime.** Each job starts a session, which pairs the agent with the environment. `agentId` and `environmentId` are the values stored during setup.

```csharp
var session = await client.Beta.Sessions.Create(new()
{
    Agent = agentId,
    EnvironmentID = environmentId,
    AsyncTools = new BetaManagedAgentsSessionAsyncToolsEnabledParams(),
    Budget = new() { MaxListCost = new() { Amount = "2500", Currency = "USD" } },
});
```

Assigning `BetaManagedAgentsSessionAsyncToolsEnabledParams` to `AsyncTools` enables async tools. The budget amount is a string of cents, so each session here gets $25.00.

**Approvals.** The agent's toolset defaults to the `auto` permission policy, under which calls can pause for approval. The runtime stage therefore includes an event-streaming loop that responds to paused calls.